Running the catalog search in an application's own code is an option for developers building on the Claude API. Such an implementation is called custom, or client-side, tool search. The alternative leaves the search to Anthropic: the developer adds a ready-made server-side tool to the request, and the API finds matching tools for Claude 4.5 and later models. That ready-made option is the tool search tool.